Up to 330 seconds are allowed for the gateway pods to disappear when a replaced beta MCP tunnel in Claude Enterprise is taken off a Helm install. Should the wait run out, inspect `kubectl -n mcp-tunnel get pods` for a pod that is stuck, and only then try the commands again. The `&&` holds back `helm uninstall` until the pods are gone:

```bash
kubectl -n mcp-tunnel scale deployment/mcp-tunnel --replicas=0
kubectl -n mcp-tunnel wait --for=delete pod --timeout=330s \
  -l app.kubernetes.io/instance=mcp-tunnel,app.kubernetes.io/component=gateway &&
  helm uninstall mcp-tunnel -n mcp-tunnel
```

These commands assume that the old install has the default name, `mcp-tunnel`.